`char_location` is the citation type used for a text document retrieved by the Claude API's web fetch tool. With citations enabled on the tool, Claude's text blocks carry a `citations` array, and each such entry has `document_index`, `document_title`, `start_char_index`, `end_char_index` and `cited_text`.

```json
{
  "type": "char_location",
  "document_index": 0,
  "document_title": "Article Title",
  "start_char_index": 1234,
  "end_char_index": 1456,
  "cited_text": "Artificial intelligence is poised to revolutionize healthcare delivery..."
}
```